An administrator may want Claude Desktop on macOS to stop requesting Screen Recording access and to stop offering screenshots of the screen or other apps' windows in Quick Entry. On a third-party (3P) deployment, turning off the boolean `quickEntryScreenshotsEnabled` (since 3.6556.1) does both, and it also drops the picture from any other app's window that is @-mentioned in a chat. Some routes stay open. Users can paste screenshots made with the operating system's tools, Claude can take pictures of its own content, and local MCP servers or desktop extensions can capture the screen. Those last two relate to `isLocalDevMcpEnabled` and `isDesktopExtensionEnabled`.